Dataset size and domain specificity, as a criterion for picking an embeddings provider, refers to the data an embedding model was trained on. It asks two things: how large the training dataset is, and how relevant it is to the domain you plan to embed. Larger or more domain-specific training data generally produces better in-domain embeddings. Developers on Claude Platform weigh this when comparing vendors, because Anthropic has no embedding model and the numerical text representations must come from elsewhere.